Seven tool names on the Claude marketplace share the `injection_` prefix within one plugin's listing. The adapter pair is `injection_adapter_read` and `injection_adapter_write`; the capture trio is `injection_capture_analyze`, `injection_capture_build` and `injection_capture_inspect`; and the dataset pair is `injection_dataset_add_sources` and `injection_dataset_create`. These are the injection tools of the plugin for product tours and live sales demos known as Reprise.